Why did a product's sales fall in one region? A question like that has several possible answers, and Claude can be asked to hold them as competing hypotheses while data comes in. The same prompt can request confidence levels in progress notes for better calibration, regular self-critique of approach and plan, and a hypothesis tree or research notes file kept current for persistence and transparency. Together with structured searching and a systematic breakdown of the task, these requests form Anthropic's sample prompt for complex research, meant for Claude's latest models (Claude 4.6 and later among them).